**`SessionStart`, `SessionEnd` and `Setup`**

`SessionStart`, `SessionEnd` and `Setup` are session lifecycle hook events in the Claude Agent SDK, and all three are TypeScript-only. A callback on `SessionStart` runs at session initialization, for example to initialize logging and telemetry. A callback on `SessionEnd` runs at session termination, for example to clean up temporary resources. A callback on `Setup` runs on session setup or maintenance, for example to carry out initialization tasks.